An interactive page that requires no external dependencies has to carry its styling and its scripts inside itself. One HTML file with CSS and JavaScript placed inline meets that condition. That is the format of every playground, meaning an explorer with visual controls, a live preview and a prompt output, produced by Playground, a plugin in the Claude marketplace.